### Failed first stdio connections in `claude -p` and the Agent SDK

`claude -p` runs Claude Code non-interactively. If a stdio Model Context Protocol (MCP) server fails its first connection in such a run, Claude continues without the server's tools, and you retry by starting the run again. When a plugin provides the server, new runs skip the connection for 15 minutes after a failure. An Agent SDK session also continues without the tools after a failed first connection, and there you retry by reconnecting the server from your code.